**Q: Brand new here. My company just gave us Claude Code. How much setup and config do I have to get through before I can use it?**

You don't have to configure anything first. There are two ways in. The first is to sign in to Claude Desktop and open the Code tab. The second is to install the command-line tool (the CLI) and start it inside any repository:

```
curl -fsSL https://claude.ai/install.sh | bash
cd <your-repo>
claude
```

Whichever route you choose, run the `/init` command once so that Claude reads your project. After that single step you're set and can give Claude Code its first task. The quickstart at code.claude.com/docs/en/quickstart has more on installation.